**How REVIEW.md in the Anthropic SDK for Java is organized**

The anthropics/anthropic-sdk-java repository on GitHub holds the Anthropic SDK for Java, which gives Java applications access to the Claude API. Its REVIEW.md file contains code review instructions in two kinds of list. One kind names the findings a reviewer should report as Important, in addition to functional bugs. The other names things a reviewer should not report.

A generator writes most of the file. Only the section titled "This repository's own rules" takes rules for reviewing the repository's hand-written code, and a change anywhere else in the file belongs in the generator.

The generated part opens with two checks against other documents. Any violation of the repository's `CLAUDE.md` is Important, and the reviewer must quote the rule that was broken. A new public name, parameter or option that the pull request (PR) description does not list is also Important.

"This repository's own rules" repeats the two-list pattern. Its list of Important findings begins with HTTP handling. An `HttpResponse` is flagged when a client, backend or interceptor neither returns nor closes it on a path that retries or throws. A request or response body is flagged when code reads it and then also sends or returns it with no `buffered()` first.

The matching list of things to leave alone has three entries:

- a test that uses `@Isolated` where the Tests section of `CLAUDE.md` asks for a `@ResourceLock`
- a warning on `System.err` that does not check the log level
- a helper that uses the default `jsonMapper()` and not the client's `jsonMapper` option